Deleting `~/.claude/data/healthcare/documents/data.sqlite` is the fix when a Claude for Healthcare plugin upgrade changes the contract database schema, a situation that the local server reports at startup along with the file's name. The `parsed/` cache does not need to be removed. Instead of a migration, the following `/contracts` command triggers an automatic re-ingest of the corpus. Anthropic's Contract Reasoning skill handles schema changes this way.